An entry with `type === "fallback_message"` in `response.usage.iterations` is the served-by signal for Claude API server-side refusal fallbacks (beta `fallbacks` parameter). It covers sticky turns, which have no `fallback` content block, so it catches cases that a scan of `response.content` misses. Pair it with a `stop_reason` check, because the fallback model can itself refuse. In TypeScript:

```typescript
const fallbackRan = (response.usage.iterations ?? []).some(
  (entry) => entry.type === "fallback_message",
);
if (fallbackRan && response.stop_reason !== "refusal") {
  console.log(`Served by ${response.model}`);
}
```